Filtering on `block.type === "text"` is how TypeScript code picks the words out of Claude's last message in a tool-using exchange. Each matching block in `finalMessage.content` carries its string in `block.text`. The `finalMessage` value comes from awaiting `client.beta.messages.toolRunner()`, the Anthropic TypeScript SDK's beta tool runner. In this example, `getWeatherTool` was defined earlier with `betaZodTool()`.

```typescript
const finalMessage = await client.beta.messages.toolRunner({
  model: "claude-opus-5-6",
  max_tokens: 1024,
  tools: [getWeatherTool],
  messages: [{ role: "user", content: "What's the weather like in Paris?" }]
});

for (const block of finalMessage.content) {
  if (block.type === "text") {
    console.log(block.text);
  }
}
```